# Briefing for payer reviewers: what the Intake & Assessment subskill should show you

**Subject.** Intake & Assessment is Subskill 1 of the Prior Authorization Review skill in Anthropic's anthropics/healthcare GitHub repository. It produces a draft recommendation on a prior authorization request, which appropriate professionals must review and confirm. Several of its instructions to Claude concern what a reviewer can see along the way.

**Messages around data calls.** The subskill draws on three MCP connectors (NPI, ICD-10 and CMS Coverage) and on WebFetch requests to official CMS and NUCC sites. Ahead of each MCP or WebFetch call, Claude is to name the connector being used and the data being queried. A brief summary of findings should follow when the results come back. Every MCP connector invocation should also end with a success notification, such as `✅📋 CMS Coverage MCP Connector invoked successfully`.

**Why the messages exist.** Four reasons are given:

- They create an audit trail of all data sources.
- They show the thoroughness of the review process.
- They make decision-making transparent.
- They highlight MCP capabilities to the user.

**Evidence behind each criterion.** A coverage policy criterion should never appear as "MET" unless specific evidence backs it. Claude is instructed to write down the exact clinical facts supporting each criterion.

**Signals of uncertainty.** The subskill asks for honest confidence ratings, with low confidence leading to warnings or human review. Borderline cases are to be flagged for human review as well. When overall clinical extraction confidence is below 60%, the warning reads "LOW CONFIDENCE WARNING - Extraction Confidence: [X]%", and the user can continue, request additional documentation or abort.